**Getting straight to the answer without prefilled text**

To have Claude begin with the answer itself, with no introductory sentence, developers using Claude 4.5 and earlier models can write the reply's first words as a final `assistant` message, known as a prefill. All other models, Claude Opus 5.6 included, return a 400 error for that. The replacement is a plain request for a direct answer, placed in the system prompt (the `system` field of the Messages API request). Your code should still inspect how the response opens.